On the last day of the month, an accountant at a large exchange client starts a fresh calculation of token costs and immediately asks Claude for the report. Claude shows a brief wait message instead.

The tres-cost-basis skill in the TRES Finance plugin for Claude Code directs this. After `triggerCostBasis` returns `success: true`, Claude polls the status about every 10 seconds:

```graphql
query CostBasisGetStatus {
  costBasisGetStatus {
    status
    firstStartedAt
    lastFinishedAt
    updatedAt
  }
}
```

While `status` is `IN_PROGRESS`, Claude shows the wait message. It does not present results or offer report downloads until `status` is `DONE`, and then it proceeds to the per-asset results. According to the skill, the calculation typically takes 10–60 seconds for small organizations but can take minutes for large ones, so the accountant may wait longer than a minute.